A freelance copywriter on Claude Pro read that some Anthropic customers have their inputs and outputs left unstored, and he asked whether his subscription came with the same treatment, including when he runs Claude Code from that account.

It does not. The arrangement he read about is zero data retention (ZDR), and it concerns certain commercial products such as the Anthropic Messages API and Claude Code on Enterprise plans. Under a ZDR agreement, coverage extends only to eligible Anthropic APIs, Anthropic products that use a Commercial organization API key, and Claude Code for Enterprise plans. Consumer products, meaning Claude Free, Pro and Max, sit outside that list, and so does Claude Code when it is used from an account on one of those plans. Anthropic describes its consumer products' data handling separately.